**Choosing the wrong Notion token for the Notion MCP server**

A developer connecting a Claude Managed Agents agent to `mcp.notion.com` may already hold a token that calls Notion's REST API successfully, and may be tempted to store it in a vault as the MCP (Model Context Protocol) credential. Authentication to the MCP server will fail with it, since that server belongs to a different auth system and hosted MCP servers typically need OAuth bearer tokens. The token that causes this mistake is the Notion integration token, recognizable by its `ntn_` prefix.